The security lead at a regional water utility keeps hearing that some defenders of essential services got to use powerful AI models on their own software early. She wants to know what that arrangement was and whom it was meant for.

The arrangement is Project Glasswing. Anthropic launched it earlier in 2026, according to the company's article of October 6, 2026. It is a limited access program, and its purpose is to give defenders of the world's critical infrastructure a head start on securing their codebases.

In practice, participating organizations put Claude Mythos models to work on the systems they defend. Anthropic named two participants in that article, Comcast and Booz Allen, whose security teams used Claude Mythos-class models to find, validate and fix vulnerabilities. Anthropic said it built the program so that defenders would be the first to be able to examine their systems the way a skilled attacker would.